A procurement manager at a bank has several vendor brochures on his desk, each promising to automate document work. His technology team argues for building something themselves, and he wants to know why another bank might have chosen that route.

Anthropic's MVB Bank case study lays out MVB Bank's reasoning. Third-party tools could have automated the work, but MVB saw two drawbacks. The tools would force business lines to adapt to the tool, and they would add another vendor for a regulated bank to govern. MVB built its AI automation in-house instead. That choice let it shape each solution around its own workflows and keep governance under its direct control. The result was a set of reusable automations that MVB calls "digital workers," 30 of its 37 built on Claude. The manager can test his brochures against the same two drawbacks.